**Typical breakpoints for hand-written media queries?**

Anthropic's article "Build responsive web layouts" gives the common device widths as 768px for tablets, 1024px for desktop and perhaps 1440px for large screens. A breakpoint is a viewport width at which styles change. Developers typically write base styles first, and a CSS media query at each breakpoint then overrides properties to adjust layout, typography and spacing. The article's example:

```css
.container {
  width: 100%;
  padding: 1rem;
}

@media (min-width: 768px) {
  .container {
    padding: 2rem;
  }
}

@media (min-width: 1024px) {
  .container {
    max-width: 1200px;
    margin: 0 auto;
  }
}
```

Here the container's padding grows from `1rem` to `2rem` at 768px, and from 1024px its width is capped at `1200px` with `margin: 0 auto`.